AdWhispr Ads, a plugin for Claude, generates a full competitive brief on any brand. The brief covers five things: the longevity curve, the top hooks, the longest-running winners, the format mix, and a positioning verdict. According to the plugin's listing in the Claude marketplace, the brief comes with a downloadable PDF.